A UX designer keeps redesigning an upload form, yet contributors still leave the summary box blank. Before trying a fifth layout, he asks why people skip it in the first place.

Steve Neola, Senior Director of Product at Scribd, offered an explanation in Anthropic's case study on Scribd, Inc. “When a creator uploads a document to Scribd or a deck to SlideShare, they’ve already done the work of creating the content,” he said. “Attaching metadata like titles, descriptions, or categories is extra work for them.” In his account, the creator's main effort is finished by upload time, and labeling comes on top of it. Scribd, Inc. found that approximately 70% of uploads had low-quality or missing metadata, and it turned to Claude to generate that metadata automatically.